**The `scan_summary` attribute in Claude Desktop on 3P scan records**

`scan_summary` is the attribute that holds the scanning model's summary, when there is one, in a scan record from Claude Desktop on third-party (3P). Scan records report the results of skill scanning to the organization's OpenTelemetry collector. Besides the summary, a record identifies the user and gives the name of the skill or plugin and the result. The summary can quote the skill or plugin, and turning content capture off doesn't stop Claude Desktop from sending it. Dropping `scan_summary` in the collector keeps the summary out of your backend.